**File frames are not files in Inference hooks**

A file frame is the request that Inference hooks send to a Claude Enterprise organization's AI security server for an upload covered by a beta file check, and it doesn't map one-to-one to a file. One file can reach the server more than once, in separate frames, each with its own `request_id` and its own verdict. A document that a member attaches in a chat or a project can produce two frames, and nothing links them. A new upload of the same file is a new frame too. Each verdict should rest only on what the frame holds, so that the same file gets the same answer.